Location, not filename, decides whether a report script for a Claude app eval may run. A teammate might drop a copy of the full viewer into the repository, or one might turn up elsewhere on disk, and in both cases it stays unexecuted while `build-report-lite.mjs` does the work. The one place to look is beside the lite builder, inside the Claude API skill's extracted directory (the "Base directory for this skill" shown at load). Only there does `build-report.mjs` get chosen.